Reading back what happened in a Claude Managed Agents session through `GET /v1/sessions/{session_id}/events` turns up no trace of the incremental preview that was shown while the agent was writing. Session thread histories lack it too. The preview events aren't stored at all, so a client sees them only on an open stream as they are sent. The events in question are `event_start` and `event_delta`, which make up the beta event deltas feature.